`client.Beta.Agents.New` and `client.Beta.Environments.New` give Go programs a way to create Claude Managed Agents agents and environments directly in code. They are the fallback, intended for cases where provisioning must be programmatic. The recommended route is version-controlled definition files synced by the CLI command `ant apply`. When a production system does use these Anthropic Go SDK methods, the create call goes in setup and stays out of the request path.